**Troubleshooting dreams in Claude Managed Agents**

Dreams are asynchronous jobs, in research preview on the Claude API, that turn a memory store and past session transcripts into a new, consolidated memory store.

**The create response looks blank.** This is the normal starting state. The returned `dream` resource has an ID with the `drm_` prefix, `status: "pending"` and `outputs: []`. The fields `error`, `session_id`, `archived_at` and `ended_at` are null. Each `usage` counter (`input_tokens`, `output_tokens`, `cache_creation_input_tokens`, `cache_read_input_tokens`) reads 0. To confirm the request, check `inputs`, `instructions`, `created_at` and `model`, which is returned as an object like `{"id": "claude-opus-5-6"}`.

**The status is `running` but `outputs` is empty.** The workflow has to clone the input store before the output store ID can be listed. A brief gap is expected, so check again shortly. The C# and Go SDKs name this array `Outputs`.

**My original store has not changed.** It is not supposed to. A dream leaves its input store untouched and writes to a separate output store, which you can review and discard if you dislike it.

**I have sessions but no store to pass in.** Create an empty memory store and supply it as the `memory_store` input.

**I am unsure whether my model is allowed.** Only these models can run the dreaming pipeline:

- Fable: `claude-fable-5-2`, `claude-fable-5-1`, `claude-fable-5`
- Opus: `claude-opus-5-6`, `claude-opus-5-5`, `claude-opus-5`, `claude-opus-4-8`, `claude-opus-4-7`
- Sonnet: `claude-sonnet-5-6`, `claude-sonnet-5-5`, `claude-sonnet-5`, `claude-sonnet-4-6`
- Haiku: `claude-haiku-5-5`